While diagramming what happens to an uploaded picture, a developer on a vintage-poster catalog hears that Claude adds a margin and wonders whether it moves the artwork. It does not. Claude's last preparation step is padding: it extends the right and bottom edges until width and height each reach the next multiple of 28 px. Every image goes through this step, whether or not it was resized first.

A poster scan that a standard-tier model reduced to 924×1307 ends up 924×1316. The width is already a multiple of 28, and the height gains 9 px. A 500×300 thumbnail, small enough to skip resizing, becomes 504×308.

Claude perceives the padded image, but the added strip holds no content, and the poster fills only the un-padded region. Since nothing is added at the top or left, the `(0, 0)` corner stays put. Any coordinate rescaling uses the un-padded, resized dimensions.